Dale coaches a community rowing club and uses Claude for odd jobs: a long article to shorten, an email that sounds too casual, a sheet of race times, a messy paragraph. He has heard about reusable setups and asks whether these small jobs need one.

An ordinary prompt, meaning an instruction typed in natural language during the conversation, covers them. Anthropic's "Skills explained" guide, dated March 5, 2026, recommends prompts for four kinds of use, each with a sample. One-off requests look like "Summarize this article." Conversational refinement looks like "Make that tone more professional." Immediate context looks like "Analyze this data and identify trends." Ad-hoc instructions look like "Format this as a bulleted list." Dale's article, email, race times and paragraph match these four in order, because each needs direction only in the moment.